For a long-term study plan with scheduled sessions that adjusts according to the history of past sessions, a law student runs `/law-student:study-plan`, the agent named Study Planner. For making flashcards or being drilled on them with Leitner-style buckets, the command is `/law-student:flashcards`, the agent named Flashcard Drillmaster. Anthropic includes both in `law-student`, the plugin for law students within the Claude for Legal repository (anthropics/claude-for-legal).